A project in Amara's construction schedule links to sixty tasks, and she needs every one of those links for a report. For values that large, the notion-api skill in claude-tag-plugins points to a dedicated Notion API endpoint that retrieves a single property's value:

```
GET /pages/{id}/properties/{property_id}
```

The skill's reference says this endpoint is needed for large values: a `rich_text` or `title` property with more than 25 items, a `relation` with more than 25 references, a `people` property with more than 25 people, and the full results of a `rollup`. Amara's sixty linked tasks form a `relation` over the 25-reference mark, so she uses it. The endpoint is paginated, which means her report has to follow the pages of results to gather the whole value.